Claude Opus 5.5 can surface issues in a financial plan that the user did not think to ask about. A follow-up prompt such as "What would a financial planner flag about this plan that I haven't asked about?" draws them out. Examples of what Opus 5.5 may raise include a narrow window for Roth conversions created by a tax bracket transition, or a withdrawal order that saves money over decades.